`workday-onboard` is the skill in the Sana from Workday plugin for Claude that builds the user's personal Workday onboard card. It makes one agent query for details of the signed-in worker, such as name and job title. Its trigger is narrow: it is to be invoked only when the user runs `workday-onboard` or asks for their Workday onboard card.